**My poller already claims the work. If I call `run()` on `EnvironmentWorker`, does it process that one item and return?**

No, `handle_item()` is the method for that. `EnvironmentWorker` is the SDK helper that serves self-hosted Claude Managed Agents (beta) environments in Python, TypeScript, and Go, and its two methods do different jobs.

`run()` (Go: `Run()`) keeps going indefinitely and picks up sessions as they arrive.

`handle_item()` (TypeScript: `handleItem()`; Go: `HandleItem()`) takes a single work item, a queue entry representing a session, that a poller has already claimed. The poller may be `ant beta:worker poll --on-work` or code you wrote. The call returns once the worker finishes with that item's session.